Terminal setup for Docker Compose work on self-hosted Claude Managed Agents, such as a rollback, has up to three parts. Always begin with this:

```bash
unset ANTHROPIC_BASE_URL ANTHROPIC_API_KEY ANTHROPIC_AUTH_TOKEN
```

Without it, Compose passes those values to the server, which uses them for model calls. Second, if the stack uses extra Compose files, list all of its files in `COMPOSE_FILE`, including `docker-compose.yml` and any `docker-compose.override.yml`. Third, if the stack has a custom project name, export that name as `COMPOSE_PROJECT_NAME`.